How Claude Code engineers get the most out of the agent is the subject of one session on Anthropic's Code with Claude site. The listing promises a walkthrough of the workflows those engineers use, and it sets two ways of working with AI against each other in the line "Stop babysitting your AI and start orchestrating it." The session's page is at https://claude.com/code-with-claude/session/sf-rearchitecting-your-workflows-with-claude-code.